**I see three places to put a new rule mid-chat: the `system` field, a user turn, or a system message in `messages`. How do I choose?**

Ask two questions. First, must the rule hold even if the end user asks for something different? If so, it is an operator-level constraint and needs the `system` role, because `user` messages are treated as coming from the end user and lose in a conflict. Second, is the conversation already cached? Editing the top-level `system` field causes a prompt cache miss for everything after it. A mid-conversation system message, appended to `messages` in the Claude Messages API, keeps operator priority and avoids that miss. It requires a supported model such as `claude-opus-5-6`. On unsupported models, migrate or use the top-level `system` field.